Data that already exists in a Claude Platform workspace remains under Anthropic's key when a customer's AWS KMS key is put to use. For that reason, a freshly created workspace is the preferred starting point, and whichever workspace is chosen has to retain data. Claude Enterprise customers face a different check: they need to know which features will be switched off or behave differently. Both points are preparation for customer-managed encryption keys (CMEK) with AWS KMS.